Four services at a municipal transit authority chat with riders, written in Go, Java, PHP and Ruby. Each has its own home-made class that stores history and resends all of it on every turn.

One Claude SDK feature can replace the four classes: the helper for message threads, a beta Messages API feature that briefly keeps a conversation on the server. The helper adds the beta header, keeps the full conversation in memory and replays it once on errors such as `thread_not_found`. Creating it differs by language:

- Go (v2.2.0 or later): `client.Beta.Messages.NewThread(anthropic.BetaMessageThreadCreateParams{...})`
- Java (3.2.0 or later): `client.beta().messages().thread(ThreadCreateParams.builder()...build())`
- PHP (1.2.0 or later): `$client->beta->messages->thread(...)`
- Ruby (2.2.0 or later): `client.beta.messages.thread(...)`

Because the helper's history lives only in memory, a service whose conversations must outlive the process still keeps its own copy.